An identity provider in a Claude parent organization can be restricted to the active users in its own synced directory, provided directory sync is set up for it. To prevent owner lockout, two groups are still allowed in: the parent organization's owners and each child organization's primary owner. Admins of the parent organization aren't exempt and must be listed as active like other users. In the split domains beta (Enterprise plans and Claude Platform, centralized management enrollment required), this restriction is the option "Only people in its SCIM directory".